Anthropic's guide "The AI Investment Firm" gives five examples of standard trading-desk analyses that traders can run through skills in a sandbox. They are transaction cost analysis (TCA), markouts, P&L explain, event studies and venue comparison. Traders reach these skills through Claude Code or a lightweight agent app, and the list is offered as examples of a desk's standard work.